**Grayed-out connectors in a WSL session: which version fixes it**

Users on a third-party provider may open the **+** menu in a Claude Code Desktop WSL session (a WSL 2 session on Windows) and find **Connectors** grayed out. Updating is the remedy, and the route varies. Microsoft Store installs get the update from the Store, others use **Help > Check for Updates…**, and if that menu item is missing, an administrator has to update Desktop. The entry becomes usable starting with Claude Desktop v7.37095.0.